**ID token signing algorithm** on an app's **Settings** tab in the Claude Console determines whether Anthropic signs that app's Sign in with Claude (beta) ID tokens with ES256 or RS256. Nothing else changes the signing. Algorithm settings in a developer's own stack, such as `id_token_signed_response_alg` in `openid-client` v5, have a narrower effect: they change only what that library or service accepts.